Backstops are the fallback limits that end a hung wrapped MCP tool call on a self-hosted worker in Claude Managed Agents (beta) when the MCP client lacks a timeout. They are not the same across SDKs, which is why TypeScript fails such a call sooner:

| SDK | Backstop | Fires after |
| --- | --- | --- |
| TypeScript | MCP SDK's default request timeout | About a minute |
| Python | Worker's tool call limit | 325 seconds |
| Go | Worker's tool call limit | 325 seconds |

Once the backstop fires, the call becomes an error tool result.